Daniel, a cloud architect at a retailer, usually refers to his Amazon encryption keys by alias. He is now registering the company's own key with Anthropic on Claude Platform on AWS and asks what exactly he should supply.

The Anthropic Terraform provider's `anthropic_external_key` resource describes an AWS key in `provider_config.aws`, which has two fields. `kms_arn` is the full ARN of the AWS KMS key. `region` is the AWS region, and it is derived from `kms_arn` if omitted.

```terraform
resource "anthropic_external_key" "example_external_key" {
  provider_config = {
    aws = {
      kms_arn = "arn:aws:kms:us-east-1:111122223333:key/abcd1234-5678-90ab-cdef-000011112222"
      region  = "us-east-1"
    }
  }
}
```

The ARN is a sample value. Two restrictions apply on Claude Platform on AWS: alias ARNs are rejected, and your organization's own key must be a single-Region key. Daniel therefore uses the ARN of a single-Region key itself, not its alias.